Mateo is pointing his company's Claude plugin at its hosted expenses server. To spare users a login, he considers pasting the team's API key into the configuration file.

The configuration belongs in `.mcp.json` at the plugin root, where a plugin references its remote MCP server by URL:

```json
{
  "mcpServers": {
    "expenses": {
      "type": "http",
      "url": "https://mcp.example.com/mcp"
    }
  }
}
```

The key must stay out. Every person who installs the plugin receives its files, so an API key or any other secret in `.mcp.json` would be handed to all of them.

Sign-in happens elsewhere. On claude.ai and in Cowork, this entry is listed under **Connectors** on the plugin's page, where each user adds or connects it and signs in through the server's OAuth flow. Claude Code loads the server with the plugin.